Azure SQL Developer is a plugin made by Microsoft and listed in the Claude plugin marketplace. It supplies agent skills for the product of the same name, Azure SQL Developer, which is the Azure SQL Database engine running locally in a container. The name therefore refers to two things: the plugin that an agent uses, and the containerized database engine that the plugin's skills cover.